**My worry with this sub-agent idea: I ask why sales changed, the PDF is just statements with no commentary, and then what? Is there an example of how Haiku dealt with that?**

There is, in the sample output of the Claude Cookbook recipe "Using Haiku as a sub-agent" (published March 13, 2024). The Claude Haiku 5.5 sub-agent reading Apple's Q2 FY2023 PDF noted that it held only condensed consolidated financial statements and no Management's Discussion and Analysis (MD&A), the commentary that typically explains what drove sales. It said management's qualitative factors were "not available in this document". It then built its key-contributor analysis from the reported figures, for instance calling Mac's 31.3% quarterly decline the largest driver of the overall drop in net sales.